When a skill in Anthropic's Small Business plugin writes in the owner's name, its SKILL.md needs a way to point at the stored description of the owner's voice. The plugin's convention is a relative path that climbs two directory levels and then enters the `shared` folder, arriving at the voice profile file:

```
../../shared/voice-profile.md
```